Each morning, a sales manager opens Claude and asks for the same pipeline summary using instructions her team saved. On busy days she forgets, and the team starts without it. She wonders why saved instructions don't just run.

She is using a skill, and she needs a scheduled task. A Claude skill is a set of instructions for a specific task, and it runs when someone triggers it. A Claude scheduled task is a saved prompt that Claude runs automatically on a schedule. It has the same access as any other task: connected tools, skills and installed plugins, plus files on the computer while the Claude desktop app is open.

Her need matches a common use, a daily pipeline digest that runs every morning at 8am and posts to Slack. Because scheduled tasks can use skills, the team's existing instructions remain useful.